A portfolio manager's workbook pulls one figure from a separate file. After an edit the check reports success, but that cell shows no number. Anthropic's xlsx skill (anthropics/skills repository) accounts for this through `not_computed`, a list returned by its recalculation script `recalc.py`. It names formulas LibreOffice cannot evaluate, even when the status is `success`. Two kinds appear: functions LibreOffice lacks, such as `_xlfn.XLOOKUP` or `_xlfn.LET`, and links to another workbook, like this one:

```
='[1]Returns Analysis'!$B$2
```

Listed cells keep what they held, and after an `openpyxl` save that is nothing until Excel opens the file. To get their numbers sooner, the skill says to read the original file with `data_only=True`, and to keep the formulas in place.